A security engineer at a sales-analytics company sees that his organization now has access to Anthropic's safeguards program. He goes to register the company's own encryption key and finds nowhere to do it.

Customer-managed keys are optional with Enterprise Frontier Safeguards (EFS) on Claude Platform, and access to them can take a day longer than EFS access. To use the company's key or a customer's key, he opens the Claude Console's Data retention page (https://platform.claude.com/data-controls/retention), selects **Organization**, and watches for **Encryption keys** to appear. Until it does, he should neither register the key nor create the workspace.

If a day passes and **Encryption keys** is still missing, he asks his Anthropic account team or contacts support.